**A teammate says a compaction summary is just a harmless recap, so printing it in our Go CLI's verbose mode is fine. Is he right?**

He isn't. With the Claude API's compaction beta (`compact-2026-01-12`), the summary that Claude returns in a compaction block can hold secrets, so your Go code should never show it or log it. Verbose terminal output counts as showing it.

Verbose mode can still report that a compaction block arrived. Assert the block's type with the Anthropic Go SDK and throw the value away with the blank identifier:

```go
for _, block := range resp.Content {
    if _, ok := block.AsAny().(anthropic.BetaCompactionBlock); ok {
        fmt.Println("compaction block")
    }
}
```

Here `resp` is the result of `client.Beta.Messages.New`. Only a fixed string gets printed, and the `_` discards the `BetaCompactionBlock` itself, so the summary text stays out of the output.